A building contractor has been asked to initial every page of a multi-page work order. He would rather not repeat the same request for each sheet.

The PDF Viewer plugin in Anthropic's anthropics/knowledge-work-plugins repository handles this through `/pdf-viewer:sign`. For initials on every page, the command batches one `image` annotation per page in a single `add_annotations` call. That action takes a list of annotations, each with its own `page` value. For the first two pages the call could look like this:

```json
{"action": "add_annotations", "annotations": [
  {"id": "sig1", "type": "image", "page": 1,
   "imageUrl": "/path/to/initials.png", "x": 400, "y": 700},
  {"id": "sig2", "type": "image", "page": 2,
   "imageUrl": "/path/to/initials.png", "x": 400, "y": 700}
]}
```

The list continues with one entry for each remaining page. These initials are images, not certified or cryptographic digital signatures.